**I'm new to the Claude API's connector endpoints and ran into a type called `BetaConnectorRBACRole`. I assumed it just describes a role on its own. Is that right?**

Not quite. In the beta organization connectors reference of the Claude API, a `BetaConnectorRBACRole` object is a pairing: it holds one of the organization's RBAC Roles (role-based access control roles) together with what that role grants for the connector in question. It is the object type documented alongside the List Connector RBAC Roles endpoint, `GET /v1/organizations/connectors/{connector_id}/rbac_roles`, which reports each role's grant for one connector. Read each such object as a role plus that role's grant for a specific connector.